**`slack_channel_set_up_settings_refused` and reply mode errors**

`slack_channel_set_up_settings_refused` is the `error_code` that the Claude Tag API (beta, Claude Enterprise organizations only) returns when it refuses a reply mode in a request that also set the Slack channel up. The reply mode, `reply_mode`, controls how Claude takes part in the channel. When the refused request didn't set the channel up, the response is a `400` with no `error_code`, so error handling for these refusals can't count on that field being present.